Three criteria must all be met before an incident, experience or outcome generally counts as an unanticipated problem involving risks to participants or others: unexpectedness, a relation or possible relation to taking part in the research, and a suggestion that participants or others face greater risk of harm than previously known or recognized. This test is attributed to the Office for Human Research Protections (OHRP) in example text of FDA-Clinical-Protocol-Template.md, which belongs to the clinical-trial-protocol skill in Anthropic's anthropics/healthcare repository.